claude.ai connectors are IPv4-only. For an MCP server to be reachable, its hostname needs an `A` record, the DNS record type that holds an IPv4 address, and that record must be available from public DNS. A hostname that publishes only `AAAA` records, which hold IPv6 addresses, can't be reached. Claude rejects the connection in that case and shows "Couldn't reach the MCP server."